Priya manages a marketing team, and every Friday she opens a dozen drafts side by side with the brand checklist and ticks boxes by hand. She wants that comparison done for her, with results posted where the team already talks.

Claude Tag, which her team uses by mentioning `@Claude` in Slack, fits this job. It reviews documents stored in a connected tool against a checklist or policy and posts its findings in the Slack thread.

It handles five kinds of review. Priya can ask it to check a single document, review a batch of documents, work through a filing list item by item, compare a draft with a past review, or run a scheduled weekly sweep. For her Friday routine, a batch review covers the pile she has now, and the weekly sweep takes over the recurring work.